To look at the data registered on an AnnData object for scvi-tools, the Bio-Research plugin from Anthropic prints two values from the object's `uns` attribute. Its scvi-tools data preparation reference names the two keys as `_scvi_manager_uuid` and `_scvi_adata_minify_type`, each beginning with an underscore, and reads them from the object `adata` like this:

```python
print(adata.uns['_scvi_manager_uuid'])
print(adata.uns['_scvi_adata_minify_type'])
```